**`web_fetch` when the organization has switched it off**

`web_fetch`, the tool that retrieves pages for an agent in Claude Managed Agents (beta header `managed-agents-2026-04-01`), depends on an organization setting as well as on the agent's own configuration. Once an administrator turns web fetch off on the Capabilities page of the Claude Console, calls to the tool come back to the agent as error results. The session is not ended by this and continues to run.